Marta is building a dashboard that counts cancelled Claude Code credentials by kind. She groups the Claude Compliance API's `claude_code_credential_revoked` activities by one field, and her totals for session tokens look far too low.

The field she used, `credential_type`, is required and takes one of five values: `agent_proxy_key`, `runner_pool_key`, `runner_token`, `session_token` or `unspecified`. It gives the kind of the revoked target only, when known. A subject-targeted revocation, meaning one aimed at something like a runner or a pool, cascades to every credential delegated from that target, whatever kind those credentials are. The field does not describe that wider set. Marta should therefore label her chart as revocation targets by kind, and she should not read `credential_type` from `GET /v1/compliance/activities` as a list of everything the cascade reached.